An IT technician at an architecture firm, Devon, is preparing the staff's computers. The designers want one workspace per building job in Claude Cowork, each holding its own files and instructions, and several machines were set up months ago and never touched again.

The feature the designers want is projects in Claude Cowork, the workspaces that group related tasks with their own files, context, instructions, and memory. Projects in Cowork require the latest version of Claude Desktop, so Devon should bring every machine up to date before the designers begin. The address claude.com/download serves both cases: it provides the download for computers that lack Claude Desktop and the update for those running an older version.